Moving an AI project from prototype to production calls for infrastructure, governance, and scaling, and Anthropic says teams can get all three by running its models on Google Cloud. The result, according to Anthropic, is a faster path to production and a way to build advanced AI agents. The offering that combines Anthropic's Claude models with Google's cloud in this way is named Claude on Google Cloud.